**A Word or Excel file that has to reach Claude**

Can a .docx proposal or an .xlsx sheet be referenced the way a PDF is? Not with the `document` content block of the Claude Messages API, which doesn't support those types. The way around is to convert the file to plain text, read the result into a string, and interpolate it into a `text` block. In Python:

```python
with open("document.txt") as f:
    text_content = f.read()

block = {
    "type": "text",
    "text": f"{text_content}\n\nPlease summarize this document.",
}
```

That block goes in the user message's `content` list. Two cases take other routes: PDF conversion for .docx files with images, and a `container_upload` block for analyzing datasets with the code execution tool.